**Q: Reviewing a pull request for our Managed Agents client. What tricky areas does the `claude-api` skill have guidance on?**

The `claude-api` skill, an open-source Agent Skill bundled with Claude Code, documents five client patterns for Claude Managed Agents (beta):

1. Lossless stream reconnect
2. The `processed_at` queued/processed gate
3. Interrupt handling
4. File-mount pitfalls
5. Credential handling

These five work well as headings for your review. Asking Claude to help debug or optimize Managed Agents code activates the skill automatically. You can also type `/claude-api` followed by prose that names the pattern you want to look at.